`sts:ExternalId` is a condition in the trust policies of the IAM roles in Anthropic's Enterprise Frontier Safeguards (EFS) CloudFormation template for a customer-held S3 bucket. Its required value depends on the `UserProfileId` parameter, which names one customer of a company offering Claude. With a UserProfileId it is `anthropic-efs:${OrganizationId}:${UserProfileId}`; without one it is `anthropic-efs:${OrganizationId}`. OrganizationId is the Anthropic organization id.

```yaml
sts:ExternalId: {"Fn::If": [HasUserProfileId, {"Fn::Sub": "anthropic-efs:${OrganizationId}:${UserProfileId}"}, {"Fn::Sub": "anthropic-efs:${OrganizationId}"}]}
```